Reloading a tab that shows a locally served Claude Managed Agents session is safe, while reusing its address somewhere else is not possible. The address is good for a single use and expires if nobody opens it within two minutes. A developer who waited too long, or who wants the Console's session viewer in another window, gets a working address from Anthropic's `ant` CLI by running the command a second time:

```sh
ant beta:sessions connect sesn_011CZkZAtmR3yMPDzynEDxu7 --web
```